**I keep hearing "event-based agent" in connection with Rogo and Claude. Isn't that just a fancy name for a watchlist alert that pings me?**

No. The description of the Anthropic and Rogo webinar "Building Long-Running Agents for Finance with Rogo and Claude" draws exactly that distinction. It says many teams still think of an agent as a watchlist alert that sends a notification, and that long-running, event-based agents work differently. It gives them three traits. They run in the background, they wake up when something happens, and they carry work forward without someone prompting them. So an alert tells you about an event, while the agent described there responds to the event by continuing the work.